A translational scientist has pages of lab findings on a new compound but no clear order for explaining, in a trial protocol, why it should help patients. The clinical-trial-protocol skill in Anthropic's anthropics/healthcare repository sets an order for the drug mechanism-of-action description in Section 6.1. The description starts with the biological target (receptor, enzyme, pathway, cell type) and the drug-target interaction, such as agonist, antagonist or inhibitor. It moves to downstream cellular effects, including intracellular signaling, gene expression changes and metabolic effects. Tissue-level effects come next, followed by clinical effects, which show how the mechanism translates to clinical benefit. The description then explains why the mechanism is relevant to the disease by connecting it to the disease's pathophysiology, and it cites supporting preclinical and clinical data. The scientist can sort her findings along that chain.